When should a warehouse-scheduling agent be reminded to get a second opinion? Its developer wants the reminder to land after the model has looked at the shift data and before it locks in a plan. The agent uses the advisor tool (beta, Claude Messages API, header `advisor-tool-2026-03-01`), which lets a Haiku executor model consult a stronger advisor model.

Anthropic's example Python loop controls this timing with a client-side constant, `NUDGE_TURN`: the assistant turn before which the reminder is injected if no advisor call has happened. It defaults to 2, when the model has typically oriented on the task but has not committed to an approach.

```python
NUDGE_TURN = 2  # inject before this assistant turn if no advisor call yet

# at the end of each loop iteration, turns counted from 1
if turn == NUDGE_TURN - 1 and not advisor_called:
    messages.append({"role": "user", "content": NUDGE_TEXT})
```

Here `NUDGE_TEXT` holds the reminder and `advisor_called` tracks earlier advisor calls.